Go 1.26.11 is the oldest Go version that can install the Claude API's command-line client from source. With that version or a later one, run:

```bash
go install github.com/anthropics/anthropic-cli/v2/cmd/ant@latest
```

Next, look at your `PATH`. The program goes into `$(go env GOPATH)/bin`, and if that folder is missing from `PATH`, add it with `export PATH="$PATH:$(go env GOPATH)/bin"` so the shell can find the `ant` CLI.